`push_message()` queues a response on `MockHttpClient`, the mock client of the Anthropic Rust SDK (beta). The type is found at `anthropic::transport::mock::MockHttpClient` and requires the `test-util` Cargo feature. A test creates the mock, queues a reply built with `Message::mock()`, and obtains a client from `api.client()`. A Messages call on that client returns the queued message:

```rust
let api = MockHttpClient::new();
api.push_message(Message::mock("Hi!"));

let message = api.client().messages().create(params).await?;
assert_eq!(message.text(), "Hi!");
```